**`retry-after` and exponential backoff: retry pacing in the Anthropic Java SDK**

`retry-after` and exponential backoff are the two sources of the pause that the Anthropic Java SDK takes before it resends a failed Claude API request. The response header states how long to wait, and the SDK waits for that long. If the header gives it nothing to follow, the SDK falls back on a short exponential backoff, meaning a brief delay that grows from one attempt to the next.